Dmitri maintains a shared HTTP client that several internal scripts use, and he keeps a table of which headers each outgoing call sets. A new script will look up a coworker's request for a higher Claude spending cap, and he needs to know whether a version header goes in the table and what value to put there.

For the Claude API's Get Spend Limit Increase Request endpoint, `anthropic-version` is an optional string header. The example call does send it, with the value `2026-10-21`:

```bash
curl https://api.anthropic.com/v1/organizations/spend_limit_increase_requests/$SPEND_LIMIT_INCREASE_REQUEST_ID \
    -H 'anthropic-version: 2026-10-21' \
    -H "Authorization: Bearer $ANTHROPIC_API_KEY"
```

Dmitri records the header as optional in his table and sets `anthropic-version: 2026-10-21` in the script, so that his call matches the example exactly.